Picture a client that read a Claude Managed Agents (beta) agent at version 2, while another caller has since moved it to version 3. The client sends an update stating 2, with a system prompt identical to the stored one, and still receives a 409 error. Matching field values don't excuse a stale number. The client should reread the agent and retry. The number being compared is the update's optional `version` field, which must be 1 or greater and must match the agent's current version whenever it is supplied.